After bringing his projects over from the standalone Claude Science app, a genomics researcher finds that Claude no longer reaches either of his lab's two analysis machines. That is expected: remote machines don't carry over, and each one must be connected again in Claude.

Claude Science (beta) in Claude can connect to a server or cluster that runs Linux, including Windows Subsystem for Linux (WSL), or that is an Apple silicon Mac. For each machine he picks one of two methods. Remote control, the recommended one, is set up with one command on the machine. SSH connects from the Claude desktop app with his existing key.

On Team and Enterprise, SSH is on by default while an admin must turn on remote control, and the options aren't available to every organization yet. HIPAA organizations can't use remote control and have their own SSH steps.